`batch_moderate_messages(messages, unsafe_categories)` is an example Python function from Anthropic's content moderation guide for Claude. It moderates an entire batch of user messages through one Claude API call. Inside, it builds a prompt containing both the messages to evaluate and the unsafe content categories, sends that prompt with `client.messages.create`, and returns the parsed JSON assessment. Here `user_comments` holds the messages and `unsafe_categories` holds the category names:

```python
response_obj = batch_moderate_messages(user_comments, unsafe_categories)
```